Keeping a prompt prefix available for an hour on the Claude API doubles what those tokens would cost as ordinary input, while keeping it for five minutes adds only 25 percent. For Claude Opus 5.6 at $4 per million base input tokens, the two options come to $8 and $5 per million. These are the cache write rates of prompt caching: 2x the base input price for the 1-hour TTL (time to live) and 1.25x for the 5-minute TTL.